**Worked example: equipping a new Claude project for a lint migration**

Dana is on a Team plan and wants Claude to bring several services up to a new lint config. She plans to use Projects, the public beta feature in which Claude runs each task as a thread, in her case as cloud sessions.

She first opens claude.ai/code/projects/browse. The page shows a **New project** button, which tells her that Projects are on for her organization, so she creates one.

In **Project settings**, she opens the Environment section. **Repositories in every thread** lists the repositories that new cloud threads clone, and she adds the shared config repository there. **Cloud environment** selects the environment new cloud threads run in, and she picks her team's. The Memory section holds **Initial goal**, the project's one-line goal, along with the project's memory files.

Her threads need a linter and a few packages. She installs them in the setup script of the cloud environment, the place for command-line tools and packages that cloud threads require.

She also relies on a skill for writing migration notes. She enables it for her claude.ai account, and cloud threads load skills enabled there. The exception, some threads in a self-hosted environment, doesn't concern her, since her team's environment isn't self-hosted. For a plugin she uses, she goes to claude.ai/customize/plugins and enables it for her account, so the cloud threads Claude starts will load it.

After the first threads have run, she opens the Usage section of **Project settings** to compare token use by thread.